An auction house writes lot descriptions with Claude from Ruby, and its gateway only recognizes keys in `x-api-key`. The Ruby SDK for API version `2026-10-21` sends `api_key:` as `Authorization: Bearer <key>`, so the developer wrote a middleware, a lambda that rewrites each outgoing request:

```ruby
send_x_api_key = lambda do |req, nxt|
  next nxt.call(req) unless req.headers["authorization"] == "Bearer #{api_key}"
  nxt.call(req.with(headers: {**req.headers.except("authorization"), "x-api-key" => api_key}))
end
```

Its first line leaves alone any request that doesn't carry the key, such as one redirected to another origin. `Anthropic::Client.new` accepts the lambda once, as `middleware: send_x_api_key`. A newer service uses `Anthropic::AWSClient`, which takes no `middleware:` argument. There the lambda has to accompany every request:

```ruby
request_options: {middleware: send_x_api_key}
```